**Which encryption key covers the actual MCP requests and responses going through a Claude Enterprise MCP tunnel?**

That depends on the Claude product making the call. MCP requests and responses follow the key coverage of the Claude product that sends them. If you use customer-managed encryption keys, look up the coverage for the product your members are using to learn how that traffic is treated. Tunnel data has its own, separate rule: your key encrypts the tunnel names and certificate authority (CA) certificates added while it is active, and Anthropic's key encrypts token names, certificate fingerprints, and connector URLs. That split doesn't decide the coverage of MCP requests and responses.